Modular design is recommended in Anthropic's guide "Building effective AI agents" because new capabilities and features emerge regularly, and an agent should be able to evolve without a radical redesign of its infrastructure. As an example, the guide describes a composition pattern with three parts. Prompts are defined in centralized configuration files or libraries. Tools are built as discrete, reusable modules. Agents are defined as needed and use only the tools or resources required for their assigned task.